A real-estate startup has an older tool server for property listings and wants its new agent to use it. The server speaks MCP, the protocol through which agents call external tools, but only over the SSE transport. The team wonders whether a rewrite must come before launch.

The rewrite doesn't have to block launch. Claude Managed Agents (beta) connects to remote MCP servers that expose an HTTP endpoint, and servers that only support SSE still work through an automatic fallback. The listings server can be declared on the agent as it stands.

SSE is deprecated, however, and a server used with Managed Agents should support MCP's streamable HTTP transport. The team can rely on the fallback for the existing server, plan its move to streamable HTTP, and build any new servers with streamable HTTP from the start.